`--complete [id]` and `--close [id]` are the two ways to end a deadline in `/deadlines`, the tracking skill of the legal-clinic plugin in Anthropic's claude-for-legal repository. The first marks the deadline done, and only after confirming with the student that the work was actually filed or submitted. The second closes a deadline without completing it and requires a rationale in the notes.

```
/deadlines --complete [id]
/deadlines --close [id]
```